**Q: How can I audit which memory files my Claude agent touched? I have the message history in Python.**

Filter the assistant messages. Calls to the Claude API's memory tool (`memory_20250818`) appear as `tool_use` blocks whose `name` is `"memory"`. Each block's `input` holds a `command`, such as `view`, `create` or `str_replace`, and a `path`, such as `/memories`. With `messages` as your list of message dictionaries:

```python
for msg in messages:
    if msg["role"] == "assistant" and isinstance(msg["content"], list):
        for block in msg["content"]:
            if block.get("type") == "tool_use" and block.get("name") == "memory":
                inp = block.get("input", {})
                print(f"[memory {inp.get('command', '?')}] {inp.get('path', '')}")
```

This prints lines like `[memory view] /memories`. What the agent read back arrives separately, in `tool_result` blocks inside user messages.